**We already have a Compliance Access Key with `read:compliance_user_data`. My understanding is that this is all we need to pull Claude Tag transcripts from Slack. Correct?**

Correct. To retrieve transcripts of Claude Tag sessions started in Slack through the Compliance API, an organization uses its existing Compliance Access Key with this scope:

```
read:compliance_user_data
```

Anthropic says there is nothing else to turn on, so no additional setting has to be enabled and the key you already hold is the one to use. The transcripts come from the Compliance API's remote session endpoints. This access was announced on November 3, 2026 as a beta for Claude Enterprise organizations.